**Same Claude sample builds in a fresh console app but not in our older project. Why?**

*The failing line is `response.Content.Select(b => b.Value).OfType<TextBlock>()`. Both projects reference the `Anthropic` package.*

Compare the two `.csproj` files and look for this line:

```xml
<ImplicitUsings>enable</ImplicitUsings>
```

Anthropic's C# SDK examples are written on the assumption that `ImplicitUsings` is on, so they often omit `using System...;` lines. A project made with `dotnet new console` has the setting enabled, which explains why the fresh app compiles. When a project file lacks that line, you have to write out whichever namespaces the code relies on:

```csharp
using System.Linq;
using System.Collections.Generic;
using System.Threading.Tasks;
using System.IO;
```

For your failing line, `System.Linq` is the one that supplies `Select` and `OfType`.